Plugin files can be saved by the Claude Plugins API while their skills remain unusable, because registration with claude.ai stopped partway. A second upload of identical files repeats that step, at the price of a duplicate version. The duplicate normally becomes the served version immediately, and members may then lose the plugin through content scanning. Uploads to a pinned plugin, one fixed to a chosen served version, never report this state. For unpinned plugins, the error is `registration_pending`.